**The Claude Console asks for a maximum content size in MB. If I add the telemetry destination through the Admin API, do I send megabytes there too?**

No, the Admin API field takes bytes. When you add an OpenTelemetry destination by request, set `traces.max_content_bytes` to a byte count that your observability platform accepts. It is the counterpart of the Console's **Maximum content size in MB** setting, which caps the content that the Claude API sends in each span and appears when **Span content** is **Full content**. The spelling depends on the SDK language: C# and Go use `Traces.MaxContentBytes`, while Java and PHP use `traces.maxContentBytes`. Send it in the same request as your platform's endpoint URL and headers.